A data analyst used to database queries writes a Slack search like `(budget OR forecast) AND NOT draft` and is puzzled when it does not behave as expected.

The slack-search skill in the partner-built Slack plugin (repository anthropics/knowledge-work-plugins) lists this among its common pitfalls. The Boolean operators `AND`, `OR` and `NOT` are not supported in Slack search, and parentheses don't work for grouping terms. The skill gives two replacements: spaces act as an implicit AND, and `-` placed before a word excludes it.

The analyst can therefore rewrite part of the query as:

```
budget -draft
```

This finds messages containing `budget` and leaves out those containing `draft`. Writing `budget forecast` with a space asks for both words together, and no parentheses should be added around any terms.